The makers of a greeting-card app would trade a little polish for speed, since shoppers tap through several Claude API verses before choosing one. Their worry is that agreeing to slightly weaker verses means a tool will silently swap in whatever runs fastest.

That isn't how the "Allow a quality drop" setting of `/claude-api latency-optimize` works. The setting keeps faster changes even when they score lower on the project's eval, as a smaller model or lower effort might. Each such change is then reported with its eval score and its time, placed beside the score and time of the current setup. The developer picks what to apply, and if that question goes unanswered, nothing is applied.

The team can therefore see how many eval points each change gives up for the seconds it saves. The comparison depends on having an eval; without one, quality can't be checked.